**Q: Opus is the top tier, right? So `claude-opus-5-6` should be able to advise Claude Mythos 5.2?**

No, that pair is invalid and the Messages API rejects it with a `400 invalid_request_error`. In the advisor tool (beta), the executor is the model running your task and the advisor is the model it consults mid-generation. Claude Mythos 5.2 and Claude Fable 5.2, built for demanding reasoning and long-horizon agentic work, have the shortest list as executors. Just two advisors qualify: Claude Mythos 5.2 (`claude-mythos-5-2`) and Claude Fable 5.2 (`claude-fable-5-2`). Even the 5.1 versions of Fable and Mythos are excluded. In Python, a valid tool definition is:

```python
tools = [
    {
        "type": "advisor_20260301",
        "name": "advisor",
        "model": "claude-fable-5-2",
    }
]
```